A product manager tells Ngozi, the product counsel for a mobile app, that the team wants an AI feature to draft replies to customer messages. Nothing has been built, and Ngozi wants to know what the plan would mean for the company's AI rules.

She can describe the plan as the argument to `/ai-governance-legal:policy-monitor`, which runs the direct query mode of the policy-monitor skill in Anthropic's claude-for-legal repository. The skill tells Claude to parse the proposed practice and diff it against the current policy on six points: use case coverage, automation level, affected parties, disclosure, vendor data use and oversight. The output states what is covered, what is missing and what is conflicting. It also gives suggested language for each gap, an entry for the use case registry if one is needed, and a timing recommendation.